**Starting a computer use project on Claude Fable 5.2. The sample I found uses `computer_20251124`. Fine to copy?**

Build on the computer use toolset instead. On Claude Fable 5.2 and Claude Mythos 5.2, `computer_20251124` was the earlier tool, and the November 9, 2026 release notes said that it returned a 400 error everywhere except Amazon Bedrock. The sample would therefore fail on the Claude API, Claude Platform on AWS, either Claude Models on Google Cloud offering, or Claude in Microsoft Foundry.

Anthropic listed this among four changes from Claude Fable 5.1 that could break code, and it directed developers to move to the computer use toolset. Amazon Bedrock was the only platform where the earlier tool didn't produce that error.